**Q: If I ask Claude Code to set up the Sentry autofix quickstart for me, what is it instructed to do before anything else? Will it just choose one of my Sentry projects?**

It is told never to pick a project for you. The `CLAUDE.md` of the quickstart (in `anthropics/claude-quickstarts`) covers setup and debugging, and its first instruction is to invoke `/claude-api`. That loads the Managed Agents API reference, which Claude Code is to treat as the source of truth for SDK calls it writes or edits instead of guessing field names. Next it is to use the Sentry plugin, which `./start.sh` installs, to list the organizations and projects you can access and ask you to choose. If the plugin's `sentry` MCP server isn't authenticated, it should ask you to run `/mcp` and sign in.